An ops spreadsheet at Ingrid's consulting firm mixes identifiers copied from many systems, and she cannot tell which ones refer to the collections that hold the firm's Claude plugins. The firm is on Claude Enterprise.

The prefix settles it. In a response from the Claude API's List Plugin Marketplaces endpoint (`GET /v1/organizations/plugin_marketplaces`), each plugin marketplace has an `id` string that begins with `marketplace_`:

```json
"id": "marketplace_01HxQ3v9KpZ2mTn8RwLc4Ys7"
```

Ingrid can filter her sheet for values starting with `marketplace_`, then match them against the `id` fields in the response's `data` array to see each marketplace's `name`. The endpoint lists the organization's own marketplaces and members' personal ones, which are created and deleted in claude.ai rather than through this API. The Plugins API works for Claude Enterprise organizations only, not for Claude Platform (Claude Console) organizations or organizations with HIPAA readiness enabled.